Lucía is building an analysis assistant for a small retail team and wants it to recall quirks in their sales data. Her current workaround is a text file of notes that she pastes into every prompt by hand.

Claude's memory tool (`memory_20250818`) fits this need. Claude writes down what it learns in files under a `/memories` directory, and the implementation is client-side, which gives Lucía full control. The Claude Cookbook's Python notebook on memory and context management with Claude Sonnet 4.6 sets up that client side with a `MemoryToolHandler` whose base path is `./demo_memory`. Its helper functions are imported from `memory_demo.demo_helpers`.

```python
from memory_demo.demo_helpers import (
    run_conversation_loop,
    run_conversation_turn,
    print_context_management_info,
)
from memory_tool import MemoryToolHandler

memory = MemoryToolHandler(base_path="./demo_memory")
```

She then hands the `memory` object to `run_conversation_loop()` through its `memory_handler` argument.